Deleting in the new projects experience through the Compliance API is counted in two places. A `DELETE /v1/compliance/apps/projects/{project_id}` on one of those projects, or a `DELETE /v1/compliance/apps/chats/files/{claude_file_id}` on one of its files, uses the shared limit and also a separate allowance belonging to the parent organization. Exhausting that allowance yields a 429 with `retry-after: 1`. One second is just the floor, so successive 429s should be met with exponential backoff instead of fixed one-second retries. The allowance is known as the delete budget.